**Q: Am I right that the Investment Banking plugin's teaser skill allows words like "leading" or "high-growth", provided they're true? And how much financial detail does it want?**

You're right about the wording. The teaser skill in Anthropic's anthropics/financial-services repository advises "aspirational but accurate language", and says that "leading", "differentiated" and "high-growth" are fine if true. The condition matters, since the words are acceptable only when they describe the company accurately. On financials, the skill asks for a balance in the anonymous one-page teaser. There should be enough detail to qualify serious buyers, but not so much that tire-kickers, people who look without real intent to buy, end up wasting the deal team's time.